Two routes lower the per-token price for an application paying base rates of $5 / $25 (input / output, per million tokens) on Claude Opus 4.5. The first is sending requests through the Batch API, which takes 50% off input and output alike. The second is switching to the model whose base rates are $1 less per million input tokens and $5 less per million output tokens. That model is Claude Opus 5.6, the recommended replacement, at $4 / $20.